**Security briefing: the grant that gives Anthropic access to a Claude CMEK key**

A customer-managed encryption key (CMEK) for Claude lives in your Google Cloud KMS key ring, and Anthropic gets access through an IAM grant on that key. Reviewers of that grant should check four points.

**The principal.** Suppose a chat message offers an "updated" service account for the grant. Do not use it. The only valid address is `anthropic-cmek-client-us@gcp-anthropic-cmek-clients.iam.gserviceaccount.com`, and one sent by email or chat must never replace it.

**The roles.** The account receives `roles/cloudkms.cryptoKeyEncrypterDecrypter` and `roles/cloudkms.viewer`. With the gcloud CLI that means two commands, and both must be run:

```bash
gcloud kms keys add-iam-policy-binding <your-key-name> \
  --project=<your-project-id> \
  --location=<region> \
  --keyring=<your-keyring-name> \
  --member="serviceAccount:anthropic-cmek-client-us@gcp-anthropic-cmek-clients.iam.gserviceaccount.com" \
  --role=roles/cloudkms.cryptoKeyEncrypterDecrypter

gcloud kms keys add-iam-policy-binding <your-key-name> \
  --project=<your-project-id> \
  --location=<region> \
  --keyring=<your-keyring-name> \
  --member="serviceAccount:anthropic-cmek-client-us@gcp-anthropic-cmek-clients.iam.gserviceaccount.com" \
  --role=roles/cloudkms.viewer
```

**The scope.** The grant belongs on the key. In the Google Cloud console, select the key's checkbox on the key ring details page, open the **Permissions** panel and click **Grant access**. Before typing anything, read the **Resource** field: it should show the key and not the key ring or project. Put the service account in **New principals**, choose Cloud KMS CryptoKey Encrypter/Decrypter, click **Add another role** to add Cloud KMS Viewer, and click **Save**.

**The organization constraint.** Domain restricted sharing (`constraints/iam.allowedPolicyMemberDomains`) blocks this grant wherever the Google Cloud organization enforces it. You can add an exception at the project level, or you can allow Anthropic's Cloud Identity customer ID. Contact Anthropic to obtain that ID.